**Q: `purview_sensitivity_labels` is null on a bunch of files in Compliance API metadata. That means they're unlabeled, right?**

No. In the response of the Claude Compliance API's Get file metadata endpoint (`GET /v1/compliance/apps/chats/files/{claude_file_id}`), a null `purview_sensitivity_labels` means that no answer is available about the file's Microsoft Purview sensitivity labels. It says nothing about whether the file had one.

One possible cause is that Anthropic had not enabled this field for your organization when the file was uploaded. The field is also always null for a project file, meaning a `project_file` whose id came from a project's attachments endpoint. The only result that means a file had no label is type `found` with an empty `labels` list.